**Briefing: Canopy, the application specified in Anthropic's long-horizon coding agent demo**

Anthropic's GitHub repository `anthropics/riv2025-long-horizon-coding-agent-demo` contains an autonomous agent system that builds full-stack applications from GitHub issues, using AWS Bedrock AgentCore and the Claude Agent SDK. It was built for the AWS re:Invent 2025 demo and is now archived: no further updates, bug fixes or security patches will be made. One of its files, `prompts/canopy/BUILD_PLAN.md`, is a project specification that tells the coding agent what to build.

**The product.** Canopy is a JIRA-like project management application with issues, sprints, Kanban boards, epics, dashboards and filtering. Its users create projects, manage backlogs, plan sprints and follow progress through dashboards and reports. The plan also sets a visual goal, asking for a professional, polished interface with "a distinctive forest-inspired color palette that avoids typical AI-generated aesthetics."

**The architecture.** Canopy is specified as a full-stack serverless application organized as a monorepo, meaning one repository that holds every part:

- Shared: Zod schemas that define the API contract
- Frontend: a React single-page application (SPA) deployed to S3 + CloudFront
- Backend: Lambda handlers behind API Gateway (HTTP API)
- Database: DynamoDB with a single-table design
- Infrastructure: an AWS CDK stack defining all resources

**The frontend.** The plan names React 18 for components, Vite 6 as the build tool, Tailwind CSS v4 through the `@tailwindcss/vite` plugin for styling, and React Router v7 for client-side navigation. State is divided in two: React Context with `useReducer` handles complex state, and React Query handles server state.